# Decision guide: network constraints in a Claude Code self-hosted environment

Self-hosted environments, in public beta on Team and Enterprise plans, run Claude Code cloud sessions through a runner on your hosts, with an optional orchestrator that starts runners on demand. Three network situations point to particular settings.

**Your GitHub Enterprise Server is routable only inside your network.** The orchestrator's SCM connector is designed for this case: a standing WebSocket connection to Anthropic's control plane through which hosted pre-session flows, including the repository picker and the branch or ref resolver, would reach the host. It isn't available, so leave all five flags unset:

- `--scm-connector-host <host[:port]>`, the server hostname, port `443` by default
- `--scm-connector-id <n>`, your organization's numeric connection ID, required with the host
- `--scm-connector-provider <slug>`, default `ghe`, pattern `^[a-z0-9-]{1,32}$`
- `--scm-connector-ca-file <path>`, an additional CA bundle in PEM format
- `--scm-connector-host-rewrite <from>=<to_host:to_port>`, an end-to-end testing aid that redirects TCP while preserving the Host header and TLS SNI

**Sessions can reach your self-hosted Agent Proxy, but the runner can't.** If your `--exec-path` program supplies a route to the proxy, or trust in its listener certificate, that the runner doesn't have, set `SELF_HOSTED_RUNNER_SKIP_AGENT_PROXY_CHECK=1`. In any other case, leave it unset. The runner skips its reachability check and registers directly, so it must have direct access to the Anthropic API. The proxy remains necessary for sessions and for HTTPS clones without `--use-anthropic-git-proxy`.

**You don't want to allow egress to `*.frame.claudeusercontent.com`.** Set `CLAUDE_CODE_DISABLE_ARTIFACT=1` on the runner. The requirement goes away, and sessions lose the Artifact tool even when the organization's admin setting enables it.